**Is there a sign-up step before trying MCP tunnels?**

*Planning next sprint. A teammate in our Claude Enterprise org mentioned tunnels, and I build on Claude Platform. Same feature, same login details?*

Budget time for an access request. On Claude Platform, MCP tunnels are a research preview, and you ask to be let in at https://claude.com/form/mcp-tunnels.

Your teammate's setup is a separate track. Tunnels in Claude Enterprise have their own documentation and their own tunnel credentials. What you will use on Claude Platform, an access token obtained through Workload Identity Federation plus the `anthropic-version` and `anthropic-beta` headers, applies to Claude Platform. Don't carry that token and those headers over to an Enterprise tunnel.